An audiobook publisher's tool sends very long manuscripts to Claude, first to count tokens and then to get chapter summaries. Before moving it from the Claude API to Claude Models on Google Cloud (Anthropic managed), the lead developer lists what needs retesting.

Most of the list can be crossed off. The request body, the response, streaming, and the `anthropic-version` and `anthropic-beta` headers work the same on this offering as on the Claude API, so the payload builder and response parser carry over.

Request size is the item to keep. Messages requests and Token Counting requests have a lower size limit on Claude Models on Google Cloud (Anthropic managed) than on the Claude API, and this tool uses both endpoints with large inputs. The developer should look up the figure under request size limits in the API overview and check the biggest manuscripts against it.